**Work that continues when an 8D cannot be drafted**

Ranked candidate causes and an evidence appendix are still delivered, as a draft, even when the 8D corrective action report is held back, and the output names the condition responsible. Just two things can hold it back. One is a nonconformance report (NCR) whose `approval_state` is anything other than approved. The other is an NCR that cites no requirement, shown by a null `requirement_cited` together with `requirement_not_locatable` set to true. Claude is given this two-condition rule by root-cause-capa, a skill in Anthropic's Claude for Manufacturing plugin.